One call to `client.messages.create` in Anthropic's Python SDK can both ask a question and return an answer backed by cited search results. This works because the search is carried out on Anthropic's infrastructure rather than in the application. The argument that makes it possible declares the web search tool, with type `web_search_20260209` and name `web_search`:

```python
response = client.messages.create(
    model="claude-opus-5-6",
    max_tokens=4096,
    tools=[{"type": "web_search_20260209", "name": "web_search"}],
    messages=[{"role": "user", "content": "Any news on the James Webb telescope?"}],
)
```

Here `client` is an `anthropic.Anthropic()` instance.